**Explicit identifiers for cross-request state in MCP**

An explicit identifier is how the Model Context Protocol (MCP), specification 2026-07-28, links several requests to the same state. When state needs to span multiple requests, as with long-running tasks or application-level handles, it MUST be referenced by an identifier that the client passes on each request. Passing it once is not sufficient, because MCP is a stateless protocol in which a server processes every request independently and infers nothing from earlier requests on the same connection.